**We gave our Claude Opus 5 deployment in Microsoft Foundry a custom name. Can I rename it, or list it in `available_models`, so that Claude for Outlook uses it?**

Neither approach works. On a Foundry direct connection, Claude for Outlook disregards any deployment whose name isn't the default, and an entry under the `available_models` key in your manifest or bootstrap response doesn't change that. Renaming is out too, because a Foundry deployment's name is fixed once it exists. Create a new deployment of the model and leave its default name in place, which for Claude Opus 5 is `claude-opus-5`.